**Parent of `anthropic.session.turn` for cross-thread turns, retries and other triggers**

An `anthropic.session.turn` span in Managed Agents OpenTelemetry tracing isn't always the child of a request span. When a turn on another thread starts it, directly or through that turn's reply, its parent is that turn's `anthropic.session.turn` span. A retry that follows a `session.thread_status_rescheduled` event shares the parent of the retried turn's span. Any trigger that is not a session request, another thread's turn or a retry, such as the end of a workflow run, gives the span no parent, so it starts a new trace.